A front-end engineer asks Claude Code to rename a component across a dozen files. He has set his tests to start in the background after every file write, and he notices several copies of the test script running at once.

The cause is a limitation of async hooks in Claude Code, which are command hooks marked `"async": true` so that Claude keeps working while they run. Each execution creates a separate background process. With the configuration below, every `Write` tool call starts its own `run-tests.sh`:

```json
{
  "hooks": {
    "PostToolUse": [
      {
        "matcher": "Write",
        "hooks": [
          {
            "type": "command",
            "command": "/path/to/run-tests.sh",
            "async": true
          }
        ]
      }
    ]
  }
}
```

He can reduce the load by having the script read the hook input from stdin and exit early for files that need no tests. Claude Code doesn't enforce `timeout` on an async hook once it is running in the background, so that setting won't end the extra processes.